A support team's assistant has a stop button, and customers press it often. Mateo, who owns the alerting, counts every step that did not finish as a failure, so he gets paged whenever people simply change their minds.

The status on OpenTelemetry spans from the Claude API and the Anthropic SDK distinguishes three outcomes:

- **`OK`:** the step completed.
- **`ERROR`:** the step failed.
- **Unset:** the step stopped without completing or failing.

One case of an unset status is the application sending a `user.interrupt` event. If the stop button sends that event, the interrupted step's span ends up unset and is not marked as an error.

Mateo changes the alert to count spans whose status is `ERROR` instead of all spans that lack `OK`. He tracks unset spans on a separate chart, which shows how often work is stopped partway.